Before trading in his old iPhone, a long-haul driver named Dmitri wants to know what happens to the rest-stop list he typed into a Home Screen tile that Claude built.

The list won't survive the move. In a custom widget made with Claude for iOS, a beta feature on the Pro, Max, and Ultra plans, entries are saved only on the device where they were entered. Dmitri loses them if he:

- Moves to a new device
- Signs out of Claude, or his session ends, for example because it expires or he uses Log out of all devices
- Deletes the Claude app
- Deletes the widget or its artifact

Device backups don't hold these entries either, so he should copy down the list before he trades in the phone.